Ghost accounts are accounts that were originally provisioned to a Claude organization with the wrong email during a Google Workspace SSO/SCIM email mismatch, on Enterprise plans or Console organizations using SCIM provisioning. They may remain after the mapping is fixed and keep occupying seats. If they fill all contracted seats, new logins fail with an out-of-seats error. Admins contact Claude's Support team to deprovision them, which frees those seats. Afterward, people with the corrected email may need to be re-invited or re-provisioned.